**Tool-result clearing in the Claude API**

Tool-result clearing (`clear_tool_uses_20250919`) is a context-management feature of the Claude API that acts on tool results in the current context window. It drops old, re-fetchable results while keeping the record that each call happened, which solves tool-result bloat: the pile-up of tool output as an agent keeps calling tools. The trade-off is that cleared results are gone from context. If the agent needs one of them again later, it has to re-fetch it with another tool call.